**The discovery document's role in signature checks**

The discovery document for Sign in with Claude (beta) tells a back end where Anthropic's public keys are: at the address in its `jwks_uri` entry. Those keys are one of two inputs that a JWT library needs to verify an ID token, the signed JWT describing the user. The document also lists signing algorithms, but that list shouldn't be passed to the library as a whole. The second input is a single algorithm, the one that the app uses. It is ES256 by default and RS256 only for an app that was switched to it.